Imagine the same request succeeding against one Claude deployment in Microsoft Foundry and failing against another with a `400 Bad Request`. Hosting can explain the difference. Deployments hosted on Anthropic accept Agent Skills, the Files API, code execution, programmatic tool calling, and web tool versions newer than `web_search_20250305` and `web_fetch_20250910`. A deployment created as Hosted on Azure intentionally refuses each of them with that status code.